**Matching a late result to its call: which identifier?**

To tie a delayed output to the slow call that produced it, an application on the Claude API sets `tool_use_id` to the `id` of the original `tool_use` block, such as `toolu_01`. It needs no other label. The API separately gives every async call a short reference inside text that it adds to results, and that reference is for Claude only. The tool loop doesn't generate it, send it or extract it, and the same goes for the rest of the API's additions to results and the system prompt.